**Claude gave me a plan to sign instead of starting the optimization. Is that normal?**

*I ran `/claude-api hillclimb` on my Claude-powered ticket classifier and expected edits right away.*

That pause is intended. Eval hill-climbing means running a fixed eval, reading the failures, changing the codebase and rerunning, and no file gets touched until you give a clear yes to the plan. Check that it has three pieces. The first is a scope table showing which files and knobs will change and which won't. The second is a decision on who applies changes: applied and then reviewed, or shown to you as a diff first. The third is a short approach paragraph describing how the loop will run. You should get this plan without having to ask for it.